A regression suite that expects Claude Sonnet 5 (`claude-sonnet-5`) to act exactly the same month after month should allow for small shifts. Anthropic holds the weights constant for that model ID, as for any other, but requests also depend on components that can be updated, among them sampling logic, safety classifiers and the request router. Changes there occasionally lead to minor differences in observable behavior. Those components are known as the serving infrastructure.